When an agent needs to keep its files, the state of its tools and its conversation from one turn to the next, Anthropic provides a hosted runtime built around that kind of persistence. The developer sets up the agent and a sandboxed environment a single time, then starts sessions that use them, and each session holds on to that state across turns. This runtime for stateful, tool-using agents is called Claude Managed Agents.